**One row in the member list needs different text**

A developer at a cheese importer builds a staff list with a "log out everywhere" link beside each name. For the person who holds the top role in the company's Claude account, the link always fails.

The Admin API member sign-out (`POST /v1/organizations/users/{user_id}/sign_out`, in beta for Claude Enterprise) refuses the organization's primary owner with a 400 and the error code `cannot_sign_out_primary_owner`. The Members page in claude.ai offers no way around this: nobody in the organization can sign that person out. The primary owner ends their own sessions from their account settings in claude.ai, and the row for the `primary_owner` role should say so in place of the link.

Only the role held in this organization matters. A member who is the primary owner of a different organization can be signed out normally.